**Q: Which Java SDK versions picked up Opus 5 and the 5.1 Fable and Mythos models?**

Two releases of the Anthropic Java SDK are involved. Version 2.52.0 (2026-07-24) added the `claude-opus-5` model. Version 2.60.0 (2026-09-01) added support for both `claude-fable-5-1` and `claude-mythos-5-1`.

Watch for similar model names when checking a dependency version. The earlier `claude-fable-5` and `claude-mythos-5` arrived in 2.39.0 (2026-06-09), and the later `claude-opus-5-5` arrived in 2.65.0 (2026-09-22). For a project that wants SDK support for `claude-opus-5`, `claude-fable-5-1` and `claude-mythos-5-1` together, 2.60.0 was the first release that covered all three.